Both an error and a warning can end a Claude Code plugin validation run with exit code `1`, though a warning does so under the `--strict` flag. For an error, `claude plugin validate` reports the verdict `Validation failed`. For a warning in a strict run, such as the one below, it reports `Validation failed (--strict treats warnings as errors)`.

```bash
claude plugin validate ./my-plugin --strict
```